# Too high or too low: comparing cost-projection errors in a Claude model search

When an eval-driven search looks for a cheaper Claude model tier and effort level, most candidate cells (tier and effort pairs) are never run. A cell is skipped if its projected cost is not under c*, the cost of the incumbent passing cell. Projections can miss in either direction.

| | Projection too high | Projection too low |
|---|---|---|
| Documented source | A token profile taken from the incumbent at a different effort | Early projections; priors alone are not a valid basis |
| Measured size | 2.8× too high in one case | About 2× optimistic in one program |
| Effect on the walk | A cheaper cell looks dearer and is set aside | Under-pruning: cells stay in that should have been set aside |
| Remedy | Match the profile to the candidate's effort | Project from measured tokens |

A sound projection multiplies the tier's token prices by a measured token profile at the candidate's own effort. A low-effort candidate therefore borrows the banked profile of a low-effort cell. The incumbent's profile at another effort overstates the candidate by roughly the effort ratio. In the 2.8× case, redoing the projection with matched effort flipped the verdict to cheaper than the incumbent.

Because either error is possible, a pruned cell is deferred and never deleted. It returns to the candidate list if the projections recalibrate.

Effort matching also applies to the extension probe. The frontier tier's low-effort cell waits above the grid and is run when the top row's low cell fails and that row's passing cells cost about what the extension tier would. A tier wrongly removed by the cost-plausibility screen can come back only through this probe.

Both measured sizes come from individual programs, so re-measure on your own eval.